Deal notes live in HubSpot, chat history lives in Intercom, and interview transcripts sit in a folder on a sales operations manager's laptop. He wants one set of customer personas that draws on all of it, and he is unsure what Claude needs before starting. The required context has two parts. First, he uploads his customer research files, such as the interview transcripts (a PDF works) and survey responses. Second, he enables Claude's access to his CRM, the system holding customer and deal records, such as HubSpot, and to his customer service data, such as Intercom. With both in place, Claude can analyze patterns across every source and create personas grounded in actual behavior rather than assumptions.